**`couldn't load your organization's managed settings`**

A developer may see this message in Claude Code after signing in to a Claude apps gateway, which delivers the organization's settings to users' machines. Claude Code states the reason for the failure, restarts in place, and picks the conversation back up. Some sessions can't restart, a background session being one example. In that case Claude Code ends the session, and the gateway sign-in is kept.